**How does someone get picked as an MCP Core Maintainer?**

*I'm a Maintainer on the Model Context Protocol (MCP) and curious about the next rung.*

SEP-2148, the MCP Contributor Ladder created 2026-01-15, sets four requirements: sustained contribution as a Maintainer or in similar roles for at least 6 months, demonstrated judgment on complex project-wide decisions, trust and respect across organizational boundaries, and deep commitment to MCP's long-term success. Appointment happens in one of two ways. A majority of Core Maintainers can nominate you, with Lead Maintainers approving, or Lead Maintainers can appoint you directly. While weighing candidates, Core Maintainers should also ask whether their current makeup adequately represents the breadth of the MCP ecosystem, including enterprise adopters that deploy MCP in production domains.